**Two automatic habits around published pages, each with its own switch**

Priyanka, a technical writer, has Claude Code publish drafts of her onboarding guide as artifacts. Two things surprise her. Claude answers comments addressed to it before she has asked it to, and the local file sometimes picks up small changes while it is being published.

Claude Code has a separate environment variable for each behavior. `CLAUDE_CODE_ARTIFACT_COMMENTS_AUTOREACT` set to `0` stops Claude from replying on its own to comments sent to it; it requires v2.1.228 or later. `CLAUDE_CODE_ARTIFACT_PUBLISH_EDITS` set to `0` stops Claude from applying small changes to an artifact's local file as part of publishing it; it requires v2.1.300 or later.

In Windows PowerShell she sets both before starting:

```powershell
$env:CLAUDE_CODE_ARTIFACT_COMMENTS_AUTOREACT = "0"
$env:CLAUDE_CODE_ARTIFACT_PUBLISH_EDITS = "0"
claude
```